# Decision guide: which effort level to pick in the Claude app

Effort is the setting in the Claude app that determines how much thinking Claude applies to a response. Moving it up buys thoroughness at a cost: replies take longer and consume more tokens, which brings you to your usage limits sooner.

| Level | Suited to |
|---|---|
| Low, Medium | Routine tasks, and making your usage last longer |
| High | The best overall balance of quality and speed |
| Extra high (xhigh) | Long-running coding and agentic tasks; available on Opus 4.7 and newer models |
| Max | Tasks that need the deepest possible reasoning and most thorough analysis |

**Is the request an everyday one?** Simple questions, basic information requests and general writing do well on the defaults. They need neither extra effort nor thinking, the separate setting that has Claude reason through a problem before answering.

**Is it a complex problem?** Raise the effort, turn on thinking, or do both. The gain is greatest for mathematical calculations and proofs, competition-level coding challenges, comprehensive project planning, detailed document analysis and multi-step technical problems.

**Is it complex coding or agentic work on Claude Opus 4.7 or newer?** Start with Extra high. It reasons more deeply than High while avoiding the full token cost of Max.

**Is it among your hardest tasks, where correctness is critical?** Choose Max, the most thorough option, and plan for longer response times.

At every level, describe the problem specifically, because a clear prompt helps Claude spend its effort and thinking time effectively.